**Q: Brand new to Claude here. My admin dropped an invite link in our chat. What happens when I click it?**

The link takes you through joining your company's Claude Team or Enterprise organization. You're prompted to sign up or log in if you aren't logged in already. Your email domain is then checked against the organization's allowed domains, and a mismatch produces an error.

With a verified domain, you're normally added automatically at the lowest available seat tier. You'd wait for an admin if the organization is at its seat limit, and possibly, on some plans, if you use a university email address.

Existing members who click the link are redirected to the chat interface.